# Decision guide: which Plugin installation setting should you remove?

The Claude Plugins API's Remove Plugin Installation Setting endpoint, offered to Claude Enterprise organizations, deletes the setting that one target holds for a Plugin. The target is either `organization` or a single RBAC Group, given by its `rbac_group_` ID. Work through these questions before you call it.

**Who owns the Plugin?** If the organization does, continue. If a member does, this endpoint is the wrong tool, and the call returns 404.

**Do you want the Plugin back on its marketplace's default?** Remove the `organization` target. The organization-wide setting disappears and the marketplace's default installation setting takes over. Settings held by RBAC Groups survive this call.

**Do you want one group to stop having its own setting?** Remove that group's target. Its members then fall back to the Plugin's organization-wide setting or to the settings of their other groups, so consider which other groups those members are in.

**Do you want both levels cleared?** Since removing `organization` leaves group settings where they are, delete the `organization` target and then each group's target in separate calls, sent one at a time.

**Does the target hold a setting at all?** Only a target's own setting can be removed, and a target with none returns 404. A common case is the Plugin that is already inheriting its marketplace's default: it has no `organization` setting, so there is nothing for the `organization` target to delete.